**Q: Wonder MCP: what can Claude actually do once it's connected?**

Wonder MCP is the connection that links Claude directly to your Wonder canvas, the design surface of the Wonder plugin in the Claude marketplace. With that link in place, Claude can do three kinds of work. It can inspect what is already there, which covers existing designs, components, variables and documentation. It can create new screens and flows. It can also edit designs in place on the canvas. For example, you could ask Claude to look over your current components and variables, add a new screen, and then revise that screen directly on the same canvas.